**Our long-running Claude Haiku 5.5 chat got dramatically more expensive per request after many tasks. Most of it is cached, so why?**

Check whether the prompt has grown beyond 100,000 tokens. With Claude Haiku 5.5 on the Messages API, crossing that size multiplies the price by 5 for all tokens in the request, not merely the ones above the line, and output tokens are included.

Caching does not keep you under the threshold, because both cache reads and cache writes count toward the 100,000. A heavily cached conversation can therefore cross it like any other. The remedy is to compact the conversation between tasks, while the prompt is still below 100,000 tokens.